# Worked Example: Tagging a Short Input Block in a Meal Plan Prompt

**The job.** An application that uses Claude on Amazon Bedrock generates meal plans for athletes. Four values arrive in `prompt_inputs` and are interpolated, that is, inserted into the prompt template at placeholders: height, weight, goal and dietary restrictions.

**The question.** These are four short lines, far from a long document. Is there any reason to mark them up? There is, because XML tags can make a prompt clearer even when the interpolated content is small. Here the benefit comes from gathering related values into one labeled block.

**The block.**

```
<athlete_information>
- Height: {prompt_inputs["height"]}
- Weight: {prompt_inputs["weight"]}
- Goal: {prompt_inputs["goal"]}
- Dietary restrictions: {prompt_inputs["restrictions"]}
</athlete_information>
```

**What the tags accomplish.** The opening `<athlete_information>` tag and the closing `</athlete_information>` tag tell Claude that everything between them is external input about the athlete, and that it should inform the meal plan Claude generates. The four fields read as one unit describing one person.

**Why this name.** A generic label such as `data` could have enclosed the same lines. The template uses `athlete_information` because more specific tag names generally work better than generic ones, and this one states whose details the block carries.

**The general mechanism.** XML tags function as delimiters, markers that set the boundaries of a piece of text. By showing how the prompt is organized, they help Claude grasp what the author intends, and the result is greater consistency and accuracy in its responses.